# Decision guide: reading an expectation's pass pattern in a skill-creator benchmark

In a skill-creator benchmark, evals run in two configurations, `with_skill` and `without_skill`, and each eval has expectations (also called assertions) that pass or fail. The plugin's analyzer agent, defined in `agents/analyzer.md` in `anthropics/claude-plugins-official`, looks at every expectation across all runs and reads its pattern as follows.

| With the skill | Without the skill | Reading |
|---|---|---|
| Always passes | Always passes | The expectation may not differentiate skill value. |
| Always fails | Always fails | The expectation may be broken or beyond capability. |
| Always passes | Fails | The skill clearly adds value here. |
| Always fails | Passes | The skill may be hurting. |

A fifth case lies outside the table. When an expectation is highly variable, the analyzer takes that as a sign of a flaky expectation or non-deterministic behavior.

After the pattern is identified, the analyzer's benchmark guidelines limit what the note may say:

- **If the skill appears to be hurting,** report the pattern and stop there. Claude is told not to suggest skill improvements, because those belong to the improvement step, not benchmarking.
- **If an expectation fails everywhere,** do not speculate about the cause without evidence.
- **If the outputs seem strong or weak,** leave that out. Subjective quality judgments such as "the output was good/bad" are excluded.
- **If the number is already in the `run_summary` aggregates** of benchmark.json, do not repeat it.

One example note from the file fits these limits: "Without-skill runs consistently fail on table extraction expectations (0% pass rate)".